A head of marketing at a home-services firm has to brief his chief executive on how acquisition went. Each channel's report claims credit for sales, and he needs a summary that doesn't blur those claims with what the business actually achieved.

Attribution PPC & Organic - Automations.app, a plugin of 16 read-only skills that can be added to Claude from the Claude marketplace, offers `attribution-executive-readout` for this. Its description says to use it when an attribution executive summary is the primary task.

The skill follows a set order. First, it describes what changed in independently deduplicated business outcomes, which are results with duplicates removed independently. Source-attributed credit, the credit assigned to each marketing source, is shown separately. The chief executive would read about the change in business outcomes at the start and see channel credit as a distinct part of the summary.